**`ANTHROPIC_AWS_WORKSPACE_ID`**

Setting `ANTHROPIC_AWS_WORKSPACE_ID` is one of two ways to tell `Anthropic\Aws\Client` which workspace to use. The other is the `workspaceId` named argument of the constructor. That class is the Anthropic PHP SDK's client for Claude Platform on AWS, it is available in beta, and it requires the `aws/aws-sdk-php` package as a soft dependency. The constructor alternative looks like this, with `$workspaceId` holding the workspace ID:

```php
$client = new Anthropic\Aws\Client(workspaceId: $workspaceId);
```